**ZDR eligibility for GitHub access in Managed Agents**

ZDR, short for zero data retention, does not cover GitHub access in Claude Managed Agents (beta). The status for `/v1/agents`, `/v1/sessions` and `/v1/environments` is not eligible, with one exception: self-hosted Managed Agents under Legacy ZDR. A session is a stateful resource, and its transcript persists until the developer deletes it.